A community organizer who runs a weekly coding meetup wanted her members to contribute to a prompting course. Before sending them in, she wanted to know which rules of conduct apply there and whom to ask if something was unclear.

The Bedrock edition of Anthropic's Prompt Engineering Interactive Tutorial has adopted the Amazon Open Source Code of Conduct, published at https://aws.github.io/code-of-conduct. Its contributing guidelines also link a Code of Conduct FAQ at https://aws.github.io/code-of-conduct-faq for more information. Any additional questions or comments can go by email to opensource-codeofconduct@amazon.com. The organizer shared the code and the FAQ with her group and kept the address for anything those two pages did not answer.